**Is there a separate parameter for memory when creating a Managed Agents session? I already pass a GitHub repo and a file.**

No separate parameter is needed. In Claude Managed Agents, a memory store (public beta; persistent text documents shared across sessions) is one more entry in the same `resources[]` array that holds your `file` and `github_repository` resources. The entry has two required fields, `type` set to `"memory_store"` and `memory_store_id` set to the store's `memstore_...` ID. As a Python dict:

```python
{"type": "memory_store", "memory_store_id": store.id}
```

The `access` and `instructions` fields are optional.

Self-hosted environments are the exception to mixing types. They attach stores in the same way, but `memory_store` is the only resource type they accept, so your repository and file entries can't go in that array there.